**Q: Claude Code was halfway through writing an answer, my laptop dozed off, and now it says "Your computer went to sleep mid-response". I went looking under network errors. Where is this actually covered?**

Look under server errors. The Claude Code error reference groups messages about a response that broke off partway in that category, even when the wording mentions your computer or the connection. The group includes:

- `Server error mid-response. The response above may be incomplete.`
- `Connection lost mid-response`
- `Your computer went to sleep mid-response`
- `Response stalled mid-stream`
- `Part of the response never arrived`
- `The response stream was malformed`

Similar messages that end in `before a response was produced` are filed under automatic retries instead.